Imagine a Rust service that already has a struct describing an invoice and wants Claude's structured outputs to match that shape. Structured outputs use a JSON schema, and Anthropic's beta Rust SDK for the Claude API can derive that schema from the struct so that the type remains the single description of the data. This capability is optional in the `anthropic` crate. It arrives with the Cargo feature called `schemars`:

```bash
cargo add anthropic --features schemars
```